Grace, an engineering director, has a bottleneck: her one architect signs off on every change, from small fixes to large redesigns, and work queues behind him. She also can't easily say afterwards who agreed to a given approach.

Claude Academy's AI-native SDLC playbook sets out governance for Claude Code plan mode, in which Claude cannot edit files until the engineer accepts the plan. The plan and its revisions are logged along with who accepted it. Approval is split by risk: the engineer approves routine changes, and anything the organization classes as higher risk goes to a tech lead or architect. The classification belongs to the organization, so Grace's team decides what counts as higher risk. Her architect then reviews the plans for those changes before code is generated, and engineers accept routine plans themselves.